**I just added the Jira & Confluence connector in Claude Tag's admin settings. How do I check that it actually works?**

Open a channel where the connector is on and start a new thread there. In that thread, ask Claude to fetch a single Jira issue or Confluence page, identifying it by its key or its URL. Pick something the dedicated Atlassian account you created for Claude can see, since the connector can read whatever that account can read. Use a fresh thread for the check: new threads get the connector automatically, while an existing thread needs you to name the service. The **Jira & Confluence** connector covers Atlassian Cloud, and one credential serves both products on the same site.